Two kinds of failed start were tightened in version 0.3.349 of the Claude Agent SDK for TypeScript. A session refused by the SDK, for example because Claude Code is too old, has its process stopped immediately on macOS and Linux, and `SpawnOptions.signal` is aborted. A query cancelled before it begins never launches Claude Code and ends in the usual `AbortError`, which is what `query()` does when given an already aborted `options.abortController`.